Apple Notes needs a different structure than a normal file output. When Claude creates content for it through the "Read and Write Apple Notes" extension in the Claude desktop app on a Mac, the user should ask for three things: HTML `<br>` tags for spacing between lines and sections, abbreviations for brevity, and priority on quick-reference information. These keep the note easy to view on mobile. An example instruction:

```
Format for Apple Notes on my phone. Use HTML <br> tags in order to create natural line breaks.
```